**What trimming covers**

Trimming Claude API input for latency includes four actions:

- Delete the parts of the prompt that the task doesn't use.
- Audit instructions, skills and tool descriptions written for older models.
- Send images at the resolution the task needs.
- In a long conversation, use context editing, which clears older content on the server.

Trimming can add a call, or add tokens somewhere else, so an eval decides which cuts are kept.